Expected inflows, expected outflows, net, low and high are the five figures laid out for each stretch of the coming 90 days, which is divided into windows of 0–30, 31–60 and 61–90 days. With sample data, the first window has USD 22,600 of inflows against USD 22,000 of outflows, a net of +USD 600. This 30/60/90-day forecast is the Step 4 output in the worked example of the cash-flow-snapshot skill in Anthropic's Small Business plugin.